Responses with no text are a case that your Messages API code should handle when you migrate to Claude Opus 5.6. The condition is that the model answers through a tool in your application. The migration checklist attaches no starting-model restriction to this item, so it holds for moves from Claude Opus 5.5, from earlier Opus models, and from Claude Sonnet 5 or later.